An IT consultant advises a dozen organizations and wants a quick test for which of them should consider hosting a capable AI model in their own facilities.

Anthropic's description of Claude via AWS AI Factories gives him one. The offering runs Claude on a dedicated deployment that AWS builds and operates in the customer's data center, and it is built for regulated and sovereign workloads. Anthropic describes three kinds of customer. Some need dedicated compute. Others work in a highly regulated industry, or operate under strict data sovereignty laws that require keeping data on premises. The offering suits these cases because inference, the running of the model, happens entirely on infrastructure at the customer's site, so prompts and outputs stay there. He can check each client against those conditions, bearing in mind that availability is limited to approved geographies.